# Questions about content you can't find in a local session transcript

These answers concern the Compliance API endpoint that returns transcripts of sessions on users' machines, `GET /v1/compliance/apps/sessions/local/{session_id}/messages`. It is limited to Claude Enterprise organizations, and coverage of some products is in beta.

**Why do long tool results stop early?**
The default for `tool_result_max_bytes` is 10,000 bytes, and `tool_use_input_max_bytes` has the same default for tool inputs. Send `-1` to get the server maximum, roughly 1 MiB for each string. A number above the maximum is reduced to it.

**Does `0` mean unlimited?**
No. It produces 400 Bad Request.

**Can the limit on `text` blocks be lifted?**
No parameter controls it. Text is always bounded at about 1 MiB, and a block that reaches the bound has `"truncated": true`.

**My filter on names starting with `mcp__` finds connectors in Cowork. Why does it find none in Claude Science?**
Cowork and Claude Code call each tool of a connector (an MCP server) as `mcp__<server>__<tool>`, which becomes the `name` of the `tool_use` block. Claude Science writes code and runs it with its `repl` tool, so the call sits within that block's `input`, in a form like `host.mcp("<server>", "<tool>", ...)`. Match on that code, and request `tool_use_input_max_bytes=-1` so the default cap doesn't end the string before the call.

**Where is the connector's output in a Claude Science session?**
It shows in the corresponding `tool_result` only if the code printed it.

**One turn is empty with `provenance.reason` equal to `not_captured`, while its neighbors are readable. Was it never stored?**
The reason doesn't settle that. It states only that no content is available for the turn. Content withheld from the Compliance API under Anthropic's data-handling policies is reported identically, even for an individual turn inside a session that was otherwise captured.